**Q: I came across something called Order by Cash App on claude.com. What is it supposed to do?**

Order by Cash App is a plugin listed in the Claude marketplace on claude.com, and its job is to bring local food ordering into Claude. The listing sums it up in one line: "Discover local food spots and order with a conversation." In practice, that means a user finds places to eat nearby and places an order by talking with Claude. The marketplace page for Order by Cash App carries an "Add to Claude" link, which opens in a new tab.